Nine tools give Claude a view of a user's investments in one personal finance app. For holdings there are `get-investment-holdings`, `get-investment-aggregated-holdings` and `get-investment-holding-price-history`. Benchmarks have `get-investment-benchmarks` and `get-investment-benchmark-performance`. The remaining four are `get-investment-allocation`, `get-investment-balance-history`, `get-investment-performance` and `get-investment-top-movers`. Together they make up the investment tools of the Copilot Money connector, which is currently read-only and is listed in the Claude marketplace.